Reviewing a machine-drafted playbook, staff engineer Oskar wants to know which advice rests on repeated experience and which on a single night. The `oncall-setup` skill in Anthropic's oncall-kit requires that evidence on the page. In Phase 1 (Mine), Claude drafts one reference file per failure class, a group of incidents sharing a symptom, following the worked example `skills/triage/references/test-failures.md`. Each file holds symptoms, first checks generalized from the queries humans actually ran, a correlation table of "if you see X and Y, it means Z" mined from the resolutions, known-cause pointers into `lessons.md`, and escalation hints. Every mined row must carry provenance in a form like these:

```
(seen 3×: INC-nnn, INC-nnn, INC-nnn)
(seen 1×, unverified)
```

Oskar can follow the incident IDs on the first kind and see that the second kind is unconfirmed.